**Does it matter how quick my verdict service is, as long as it beats the timeout? I assumed Inference hooks ran off to the side.**

Speed matters, because the check sits in the request path. Once a Claude Enterprise organization enforces Inference hooks, each governed request takes longer by one round trip to your AI security server, the HTTPS service that returns allow or deny. A server that takes 2 seconds stays inside the default 5,000ms verdict timeout, yet those 2 seconds are added to every governed request in the organization.

Make the verdict path fast, and run load tests against the server before you roll it out to a large organization.